**New to this. What should my environment look like before I call Claude Managed Agents on Amazon Bedrock? I still have a Bedrock bearer token exported from another project.**

Three things need to be in place for the Claude Managed Agents beta on Amazon Bedrock:

1. Your requests are signed with an IAM role's credentials.
2. `AWS_REGION` is set to a region where Claude Managed Agents is available.
3. `AWS_BEARER_TOKEN_BEDROCK` is unset.

The third item applies to your leftover token. Removing that variable lets the SDK client sign requests with your AWS credentials, which is how this service authenticates:

```bash
unset AWS_BEARER_TOKEN_BEDROCK
```

The bearer tokens used with Claude in Amazon Bedrock (`bedrock-mantle`) don't work with Claude Managed Agents.